**How a user interaction becomes fresh data**

When someone interacts with an interface embedded in a chat and it refreshes, the request passes through the agent on its way to the Model Context Protocol (MCP) server. The interface, running in an iframe, issues `tools/call` to the agent, which forwards the call and relays the server's new data back. The initial content arrived earlier, when the agent made its own `tools/call` and pushed the result into the iframe. Afterward the interface may send a context update to the agent. This is the typical sequence for an MCP App.